A white-label menu-design service lets each restaurant group upload branding instructions for Claude. The developer's current workaround is to prefix every upload's label with the customer's name and filter on that prefix in application code.

A label is not a boundary. These uploads are custom Agent Skills (folders of instructions, scripts and resources), and their isolation boundary is the workspace. A multitenant platform built on the Skills API should create one workspace per tenant, which gives each restaurant group's Skills hard isolation from every other group's.

Cloud platforms need an extra check. On Claude Platform on AWS and on Claude Models on Google Cloud (Anthropic managed), the cloud provider's IAM decides who can access workspaces. Review that access model before depending on workspaces for tenant separation there. On Google Cloud, for instance, an IAM role applies to every workspace in the project.